**`BetaWebFetchURLSourceToolReference`**

`BetaWebFetchURLSourceToolReference`, defined in the Claude API beta Messages reference, is a single entry in the `tools` list of a web fetch tool filter. A tool filter is one of the settings that decide which tools' results contribute URLs that web fetch may fetch. The entry has two fields: `type`, which is `"tool_reference"`, and `name`, a string. The name must belong to a tool declared in the same request's `tools[]`.

```json
{
  "type": "tool_reference",
  "name": "<name of a tool declared in tools[]>"
}
```